**What kind of company is HubSpot, the one in the Claude Platform customer case study?**

HubSpot is an agentic customer platform that helps marketing, sales and customer service teams drive growth. It serves hundreds of thousands of customers worldwide, ranging from startups to enterprise organizations, and its tools are designed to unify customer context so that growth is easier and faster. The Claude Platform case study about the company, titled "HubSpot reclaims time for creativity with Claude," lists its industry as software, its size as large and its location as North America.